**Case study: Power Digital, Nova and Snowflake**

Power Digital is a marketing agency. It builds Nova, a platform used by its own teams and by its clients. Clients connect their data through Nova, which runs on Snowflake and powers reporting, in-house tools and models that improve marketing performance.

Snowflake serves the agency in two ways. First, it lets Power Digital set up a secure data environment for each client quickly. Second, through Snowflake Cortex AI, the agency runs models like Claude directly on that data, within the existing governance framework.

Anthropic's article of September 23, 2026 reported that Claude ran across Power Digital, from client deliverables and finance operations to the models built into the agency's own products. Usage had grown from about 12 engineers in January to more than 800 people by the time of publication.

The agency had been a Snowflake customer for five years when, in 2026, it expanded its Snowflake commitment through Claude Marketplace, which lets companies apply part of an Anthropic commitment to partner tools (an option in limited preview at that date). The spend came from a budget that was already approved, so Power Digital's teams could scale their Snowflake usage quickly. John Saunders, Senior Vice President, Innovation at Power Digital, said the company manages hundreds of tools, and he described the purchase this way: "Claude Marketplace let us bring Snowflake, which holds our clients’ data, into the same Anthropic commitment. By the time we asked, the contract was already being drawn up."